**I'm new to Claude Managed Agents. I have a few specialist agents, and I want my main agent to be able to start them as threads. Where do I list them in Terraform, and how many can I have?**

List them in `multiagent.multiagent_20261001.subagents.enabled.predefined_agents` on the main agent's `anthropic_beta_agent` resource in the Anthropic Terraform provider. That attribute holds the predefined agents that the agent can spawn as session threads, and it takes at most 20 entries. Its default is null. Null and an empty list mean the same thing: no predefined agents. Here `researcher` is another `anthropic_beta_agent` resource in the same configuration:

```terraform
multiagent = {
  multiagent_20261001 = {
    subagents = {
      enabled = {
        predefined_agents = [{ agent = { id = anthropic_beta_agent.researcher.id } }]
      }
    }
  }
}
```